**Worked example: dating Anthropic's 2025 model training and retention changes**

*Question.* A Claude Pro subscriber, who also runs Claude Code with the same account, has seen two dates for Anthropic's Privacy Policy changes on model training: September 28, 2025 and October 8, 2025. Which date is right, and what did the changes say about this account?

*Step 1: settle the date.* The changes were first announced for September 28, 2025. A follow-up update then moved their effective date to October 8, 2025, so October 8 is the date to use. The shift covered the changes on model training, data retention and technical information. The follow-up made one other minor edit: it clarified language in Section 10 about how Anthropic communicates with users and promotes its Services.

*Step 2: check whether the account is covered.* The model training change named Anthropic's consumer products: Claude Free, Pro, and Max, plus Claude Code when used with those accounts. A Pro account is on that list, so both the subscriber's chats and their coding sessions fall within it.

*Step 3: apply the condition.* Anthropic stated that it may use chats and coding sessions to improve Claude if the user chooses to allow it. The subscriber's own choice decides the outcome.

*Step 4: find the retention period.* For data that a user allows Anthropic to use to improve Claude, the update set retention at 5 years. It applied that period to feedback too, such as a rating sent with the thumbs up/down button.

*Answer.* The effective date was October 8, 2025. If the subscriber allows it, their chats and Claude Code sessions may be used to improve Claude and are retained for 5 years.